# Checks around file writes and tool calls in Claude Code

Claude Code, Anthropic's terminal coding tool, works by calling tools such as Bash, Read and Edit. Versions 2.1.160 and 2.1.161 adjusted the rules around those calls, adding prompts in two places and loosening two other behaviors.

The first new prompt covers shell startup files. From 2.1.160, Claude Code asks before writing to `.zshenv`, `.zlogin` or `.bash_login`, and it does the same for `~/.config/git/`. The stated reason is that such writes could otherwise lead to unintended command execution.

The second prompt applies to `acceptEdits` mode. Some build-tool configuration files grant code execution, and since 2.1.160 this mode stops to ask before writing them. Files and directories in this group include:

- `.npmrc`
- `.yarnrc*`
- `bunfig.toml`
- `.bazelrc`
- `.pre-commit-config.yaml`
- `.devcontainer/`

In the other direction, 2.1.160 relaxed the read-before-edit check, the rule that a file must be viewed before the Edit tool changes it. A `grep`, `egrep` or `fgrep` command now satisfies that check, provided the command targets a single file. After such a search, Edit does not need a separate Read of the file.

Version 2.1.161 then changed parallel tool calls, where several calls are issued in one batch. A Bash command that failed used to cancel the other calls in its batch. Now each tool returns its own result independently, so a failing shell command leaves the rest of the batch to run.